**Building a Claude button in a mobile or desktop app**

An app that draws its interface without HTML can still offer the sign-in or Linked billing button of Claude Platform OAuth (beta). It reproduces the specified colors and sizes, and on any resize scales the sizes together while the border and focus outline stay fixed. Since the label already names the button, the app hides the logo from screen readers, which the web button achieves with `aria-hidden="true"` on its `<svg>`. The logo artwork for such a button is the file `claude-logo.svg`.